**Requirements for covering a whole GitHub organization with Code Review**

Organization-wide coverage in Claude Code Review means setting **Review runs** on a GitHub organization's row so that Claude reviews pull requests across its repositories. It has three requirements, and all of them must be met. First, the GitHub account connected to Claude is an owner of that GitHub organization. Second, the organization is on github.com; personal GitHub accounts aren't eligible. Third, a monthly spend limit is set, either for the Claude organization or for Code Review.